The six input variables of `customer-bucket-setup.tf`, the Terraform file for an Amazon S3 bucket used with Claude's Enterprise Frontier Safeguards (EFS), fall into two groups. `bucket_name`, `organization_id` and `region` have no default. `user_profile_id` defaults to an empty string, `transcripts_expiry_days` to 28 and `review_expiry_days` to 2555. Anthropic publishes a copy of the file in its documentation for reading only. That copy holds `o-xxxxxxxxxx` where Anthropic's AWS organization ID belongs, so never deploy it. Apply the file that the Claude Console gives you.